Counting thinking tokens with the Claude Agent SDK for TypeScript improved in two ways in release 0.3.257. A result message's `usage.output_tokens_details.thinking_tokens` value, which had been showing 0, was fixed to give the session's real count. `ModelUsage` also gained its own figure for thinking. Adding that figure to `outputTokens` would count tokens twice, because it is a subset of them. The new field is named `thinkingTokens`.